**Q: Is it enough to send a customer's Claude user profile ID on their first request, and does it travel the same way on Amazon Bedrock?**

No on both counts. The `uprof_` ID goes on every request for that customer. On the Claude API it travels in the `anthropic-user-profile-id` header; the SDKs and the CLI provide a `user_profile_id` argument, in each SDK's casing. In Python:

```python
message = client.messages.create(
    model="claude-opus-5-6",
    max_tokens=16000,
    messages=[{"role": "user", "content": "Hello"}],
    user_profile_id=profile.id,
)
```

Amazon Bedrock takes a top-level `user_profile_id` body field instead of the header, and only on models and endpoints that accept it; elsewhere it can return a 400. Link your AWS account to the organization holding the profiles first. A successful Bedrock response doesn't confirm that the ID matches a profile.